A code-review service has an agent run test suites from pull requests written by strangers. In the team's prototype, the credential used to fetch work is copied into every container, right beside the untrusted code, and the containers have no limits on what they consume.

Anthropic's `cma-sandboxes` Helm chart for Claude Managed Agents (beta) arranges this differently. The chart's dispatcher, the component that polls for work and gives each session a pod, is the only holder of the environment key. The sandbox pods where the tests run don't have it.

Each of those pods runs under gVisor and sits behind network policies that the chart provides. Every pod also has a separate filesystem and its own resource limits, so the test run for one pull request works in a space apart from the rest.